`output_format` is the argument of `client.messages.parse()` in Anthropic's Python SDK that takes a Pydantic model. This method is the recommended one for JSON outputs, the structured outputs feature that sets the format of Claude's response.

```python
from pydantic import BaseModel
# ...

class ContactInfo(BaseModel):
    name: str
    email: str

client = Anthropic()

response = client.messages.parse(
    model="claude-opus-5-6",
    max_tokens=1024,
    messages=[{"role": "user", "content": "Extract the contact: John Smith (john@example.com)"}],
    output_format=ContactInfo,
)
print(response.parsed_output)
```

The SDK transforms the Pydantic model's schema and sends it as `output_config.format`. It then validates the response and places the parsed model in `response.parsed_output`.